A newcomer to the Claude Agent SDK who needs to learn the basics can begin with the simple introductory example in Anthropic's demo collection. To reach it, clone `anthropics/claude-agent-sdk-demos` and change into the `hello-world` folder, home of the Hello World demo. The example is meant to be run locally as demonstration code; deploying it to production or running it at scale is not its intended use.